Skipping Enterprise Frontier Safeguards (EFS) for an end customer doesn't mean skipping the step that identifies that customer to Anthropic. Take a company serving Claude through Amazon Bedrock that signs up two customers, one on EFS and one not. Both get a user profile in the company's Anthropic organization. The first profile is linked to a Bedrock project. The second needs no project, and the company creates it without the attestation.